**My script should log proof that a Slack channel was removed from Claude Tag. Can I fetch the channel afterward and log its status?**

That fetch won't work, because requests with a removed channel's ID return `404` from then on. Log the confirmation that the delete request returns instead. It is a JSON object with three fields:

```json
{
  "type": "slack_channel_deleted",
  "slack_channel_id": "slch_011CZkZmRt4vNq8sHbYw2KdX",
  "id": "slch_011CZkZmRt4vNq8sHbYw2KdX"
}
```

The `type` field is `slack_channel_deleted`, and in this example both `slack_channel_id` and `id` carry the channel's `slch_` ID. If a later step in your script uses the same ID, have it expect the `404`. All of this applies to the Claude Tag API, a beta available only to Claude Enterprise organizations.